**We're upgrading an agent to the 4.6 models. I assume Opus and Sonnet treat our old thinking budget and interleaving beta identically?**

The budget, yes. The beta, no. Claude Opus 4.6 and Claude Sonnet 4.6 both still accept extended thinking (thinking type `"enabled"` with `budget_tokens`), it is deprecated on both, and both support adaptive thinking and effort.

The `interleaved-thinking-2025-05-14` beta, which lets extended thinking happen between tool calls, splits them. On Claude Sonnet 4.6 it interleaves, but that use is deprecated, so use adaptive thinking instead. On Claude Opus 4.6 it has no effect, because only adaptive thinking interleaves there. Moving the agent to adaptive thinking gets interleaving on Claude Opus 4.6 and avoids the deprecated path on Claude Sonnet 4.6.